# Limitation of Liability in the vendor-agreement-review Skill

A limitation-of-liability clause sets a ceiling, or cap, on what a party owes when something goes wrong. The vendor-agreement-review skill, part of the commercial-legal plugin in Anthropic's claude-for-legal GitHub repository, takes a firm position on it: "The cap amount is the least important part of the cap." The skill tells Claude not to reduce the clause to a single "check liability cap against playbook" line item. The finding must instead state four dimensions explicitly: direct versus indirect/consequential damages, the cap base, the interaction between cap and carveouts, and the team's playbook position on each dimension.

**Damages covered.** Claude establishes whether the cap reaches all liability or only direct damages, and states both treatments. A 12-month cap on direct damages that leaves consequential damages uncapped is, in the skill's words, "a completely different position" from a 12-month aggregate cap.

**Cap base.** The base is the sum that the cap is measured against. The phrase "12-month cap" has five readings in the skill: fees paid in the 12 months preceding the claim, fees payable in the current 12-month period, fees over the last 12 months of usage, fees under the current order form, and total fees ever paid. Because these can differ by an order of magnitude, Claude quotes the language verbatim and flags ambiguity for confirmation before signing.

**Carveouts.** A carveout is a category of liability that sits above the cap. The skill's illustration is a $100K cap with uncapped indemnity for data breach, IP and confidentiality, which it calls functionally uncapped for the claims that actually arise in SaaS disputes. Claude lists what lies above the cap and what lies below it, then judges whether the capped surface is meaningful or nominal for that vendor's risk profile.